`crm-insights` is a skill in the Windsor.ai for CRM & Pipeline plugin, which is listed in the Claude marketplace. Working through Windsor.ai, it reports, ranks, compares and trends CRM (customer relationship management) performance. It covers six systems: HubSpot, Salesforce, Pipedrive, GoHighLevel, Zoho CRM and ActiveCampaign.